**Q: What happens during the grace window after a session hits `--kill-session-after-min`?**

On a Claude Code self-hosted runner on v2.1.260 or later, the window (15 minutes by default) plays out according to the session's state:

- A session waiting on its user is released.
- A session whose turn has ended and that holds only background tasks gets up to 60 seconds for those tasks to finish, and is then released.
- A session with a running turn is released once the turn finishes or the session next waits on its user.

A released session resumes when its user sends the next message, from a fresh clone, so unpushed work is gone. Anything still on the runner when the window ends is terminated. Self-hosted environments are in public beta on Team and Enterprise plans.